A brand-new deployment of self-hosted Claude Managed Agents on Kubernetes needs extra preparation if its sandboxes will use the standard container runtime, `runc`. The operator works through the stack install as far as saving the sandbox values file, `cma-values.yaml`, and holds off on the last Helm command. Three tasks fill the gap: label and taint the sandbox nodes, apply the RuntimeClass, and add the `runtimeClass` values. With those finished, the top directory of the archive for the server's release is the place to run `helm install`:

```bash
helm install cma kubernetes/chart --namespace cma -f cma-values.yaml --wait
```